**Looking for a session timeout setting in the request**

A developer wiring shell access into a Claude integration might search the Messages request for a way to keep a shell open for an hour. The request is the wrong place to look. The Claude API carries nothing about a shell session between requests, so the starting, lifetime and restarting of the shell are handled in the developer's own code, which holds the process. That is how the bash tool, version `bash_20250124`, is designed to be used.